**Q: I'm browsing Anthropic's knowledge-work-plugins repo on GitHub and found something called search-strategy under enterprise-search. What is it for?**

It is a skill in the enterprise-search plugin, defined in `enterprise-search/skills/search-strategy/SKILL.md` in the anthropics/knowledge-work-plugins repository. The plugin searches across a company's tools, such as email, chat, documents and wikis, and this skill covers "Query decomposition and multi-source search orchestration."

That work has four parts. The skill breaks a natural language question into targeted searches for each source. It translates those queries into the syntax that each source uses. It ranks the results by relevance. It also handles ambiguous questions and fallback strategies.